Legal sends a short note to the developer of an internal onboarding Q&A bot at a benefits consultancy: "We have a BAA with Anthropic. Doesn't that block the safeguards you wanted?"

The answer depends on the platform. A Business Associate Agreement (BAA) is the agreement with Anthropic that HIPAA readiness requires, and it rules out Enterprise Frontier Safeguards (EFS, in beta) on two other platforms. This bot runs on Claude Models on Google Cloud (Anthropic managed), where a BAA on its own doesn't prevent EFS.

Other limits remain. An organization with HIPAA readiness turned on can't get EFS, the BAA doesn't cover EFS, and protected health information (PHI) must stay out of EFS workspaces. A company that has both a BAA and Legacy Zero Data Retention uses EFS in a new organization.